Two modes make up `ant beta:sessions connect`, the `ant` CLI command (1.32.0 or later) for attaching to a Claude Managed Agents session. The default is the terminal view, which runs only in an interactive terminal. The second is selected with `--web` and opens the Claude Console's session viewer in a browser. Sending messages, interrupting the agent, and allowing or denying tool calls are possible in either one.

```bash
# Terminal view
ant beta:sessions connect sesn_011CZkZAtmR3yMPDzynEDxu7

# Browser viewer
ant beta:sessions connect sesn_011CZkZAtmR3yMPDzynEDxu7 --web
```